**"Work with thinking blocks": the Claude cookbook entry on adaptive thinking**

"Work with thinking blocks" is a Claude Platform cookbook entry listed with Anthropic's thinking examples. It uses adaptive thinking on the Claude API and covers what a developer can do with thinking blocks, the parts of a response that hold Claude's reasoning. The developer can read the reasoning from those blocks, can stream it as it arrives, and can count the tokens that the reasoning takes.